A freelance developer finds, in Zoom's example mobile apps, a small JSON message for opening links. It is documented, so he is ready to build his client's link handling on it.

The samples validation in the Zoom plugin's virtual-agent skill (anthropics/knowledge-work-plugins) lists this under its contradictions and caveats. Zoom's Android and iOS sample repositories still document the legacy command contract:

```json
{"cmd":"openURL","value":"..."}
```

They do so while marking it deprecated, so its presence in the samples does not make it current. The latest commits seen during validation, both from 2024-10-16, touch the same area: `faab2b6` on Android references the `OpenUrl` deprecation, and `dd31e95` on iOS references a URL opening method update. He should treat the `openURL` command as deprecated.